# The Balance Sheet in the 3-statement-model Formula Reference

Anthropic's GitHub repository anthropics/financial-services contains a model-builder agent plugin, and that plugin includes a skill called 3-statement-model. The skill's formula reference, `references/formulas.md`, sets out standard structures for the balance sheet, the cash flow statement and the income statement, along with check formulas that tie the three statements to each other and to their supporting schedules. Most balance sheet lines in this layout are pulled from another statement or schedule.

**Assets.** Current assets consist of three lines. Cash comes from ending cash on the cash flow statement, while Accounts Receivable and Inventory both come from the working capital schedule. There are two non-current assets: net PP&E (property, plant and equipment), taken from the depreciation and amortization (D&A) schedule, and the Deferred Tax Asset for net operating losses (NOL), taken from the NOL schedule.

**Liabilities.** Current liabilities are Accounts Payable, from the working capital schedule, and the Current Portion of Debt, from the debt schedule. Long-Term Debt is drawn from the debt schedule as well, and Total Liabilities follows it.

**Equity.** This part holds Common Stock and Retained Earnings, and the retained earnings schedule supplies the second of these.

The layout closes with a single test:

```
CHECK: Assets - Liabilities - Equity = 0
```

The same test reappears among the check formulas as the BS Balance Check. Two cash checks accompany it, and each must also come to 0. The Cash Tie-Out subtracts Ending Cash on the cash flow statement from Cash on the balance sheet. Cash Monthly vs Annual subtracts annual Closing Cash from monthly Closing Cash.